**How a schema mismatch is reported under Structured Outputs v2**

When Claude Opus 5.6 or Claude Sonnet 5.6 can't produce a response matching the schema under Structured Outputs v2, the signal depends on where the model is called. On Amazon Bedrock, the caller gets a 400 error; Anthropic's changelog said on Dec 21, 2026 that this applied "for now". Otherwise the response finishes with a newly added stop reason, the marker of why a response ended, and its name is `schema_enforcement_failed`.